**The `onboarding` skill's notice before asking for rates**

The `onboarding` skill in the Claude for Manufacturing plugin tells Claude to say where commercial rates will go before it asks for them. The numbers (labor rate, burden rate, margin rules and downtime cost per hour) go onto the plant's private rates page in their Claude account. They never go onto the setup page and never onto a customer quote. A plant that wants the stricter route can set the `MFG_*` environment variables instead.